**I've seen the `agent` field of a Claude Managed Agents session written as a plain ID in one place and as an object in another. Which is valid in TypeScript?**

Both are. `client.beta.sessions.create` accepts the ID alone or an object that also names the version:

```typescript
const a = await client.beta.sessions.create({
  agent: agent.id,
  environment_id: environment.id,
  async_tools: { type: "enabled" },
});

const b = await client.beta.sessions.create({
  agent: { type: "agent", id: agent.id, version: agent.version },
  environment_id: environment.id,
  async_tools: { type: "enabled" },
});
```

Either way, `agent` here is the object returned by `client.beta.agents.create()`. A session needs an agent that already exists, so `agents.create()` is the required first step, and neither form creates the agent for you.